# Porting notes: moving a WIF admin job from the Python SDK to the `ant` CLI

A GitHub Actions job manages Workload Identity Federation (WIF) resources through the Claude Admin API, using an `org:admin` federation rule that is enabled for more than one workspace. The Python version reads:

```python
client = anthropic.Anthropic()

service_accounts = client.organization.service_accounts.list()
```

The client takes no arguments because the job sets `ANTHROPIC_FEDERATION_RULE_ID` (`fdrl_...`), `ANTHROPIC_ORGANIZATION_ID`, `ANTHROPIC_SERVICE_ACCOUNT_ID` (`svac_...`) and `ANTHROPIC_IDENTITY_TOKEN_FILE`. `ANTHROPIC_IDENTITY_TOKEN` or constructor arguments would also serve.

**What carries over.** Like the SDK, `ant` exchanges the identity token on the first request, then rereads it and exchanges again before the access token expires. Only a curl port would have to trade the JWT for a short-lived bearer token itself and send it in the `authorization: Bearer` header. The line `unset ANTHROPIC_API_KEY ANTHROPIC_AUTH_TOKEN` also stays, as both variables win over federation.

**What breaks: repeated commands.** With environment variables, or with the flags `--federation-rule`, `--organization-id`, `--service-account-id` and `--identity-token-file`, every `ant` command starts its own exchange. Anthropic by default accepts a token carrying a `jti` claim one time only. GitHub Actions tokens carry it, so the second command with the same token is rejected.

**What breaks: the workspace.** `ANTHROPIC_WORKSPACE_ID` is required only when a rule covers all workspaces or several, as this one does, even though the `org:admin` endpoints ignore the binding. The SDK passes the variable into the exchange. The CLI does so only through a federation profile, and `--workspace-id` never gets there.

**Fix for both.** Use a federation profile, which caches the access token between commands. Set `workspace_id` in it and put its name in `ANTHROPIC_PROFILE`.